Keeping an option alive as a hedge is unnecessary when it fails to take first place at every weighting a reasonable reviewer would consider. Such an option is out of contention, not a near miss, so a trade-study memo should state that and may advise removing it from further consideration. This position comes from the sensitivity-analysis guidance of trade-study-report, one of the skills in the Claude for Manufacturing plugin.